Apple's statements for the quarter ended April 1, 2023 cover only part of the 2023 financial year. Claude Haiku 5.5, extracting from them as a sub-agent, flagged this itself: the data was limited to the quarter and the six months year to date, Q4 FY2023 numbers were absent, and the document was not a 10-K for the full year. The remark is labeled "Full-Year Note" in the Q2 FY2023 sample output of the Claude Cookbook recipe "Using Haiku as a sub-agent".